**Q: A teammate said Claude can look over our GitHub pull requests automatically. What is that, and can we trust it to catch everything?**

That feature is Code Review, available to Claude organizations on Team and Enterprise plans. With it turned on, Claude reviews pull requests in your GitHub repositories. Several agents read each change alongside the surrounding code and look for issues such as logic errors, security vulnerabilities, or broken edge cases.

You can't count on it to catch everything. Code Review uses AI, so it may miss bugs, security vulnerabilities, or other issues. When a review comes back with no findings, that result doesn't mean the code is error-free or secure.